**"+ Add notification" for Claude Console Workspace spend**

"+ Add notification" sets up an email notification that is sent when a Claude Console Workspace's spend reaches a specific amount. The option sits under Email notification in the Workspace's spend settings. To get there, go to the Workspaces page (platform.claude.com/settings/workspaces), select the Workspace, and click "Spend limits" in the panel that opens.